Must the replacement limit be larger than the original one when a Claude Managed Agents session has paused for spending? It need not be. The figure to clear is what the session has consumed at list cost, which the `session.usage` event reports just before the session goes idle. Any amount above that figure resumes the work, whether it sits over or under the former cap. This rule governs every change to the `budget` value of a session stopped with `stop_reason: budget_reached`.